**API version and the Anthropic PHP SDK's major version**

An API version accompanies every request to the Claude API. In the Anthropic PHP SDK, that version is tied to the package's major version: requests use whichever API version was current when the installed major version was released. Moving to a new API version is done by upgrading the SDK to a new major version. SDK version 1.0.0, for example, is the first on API version `2026-10-21`.